**Listing every TODO comment along with who wrote it**

Marcus leads a team that inherited an old codebase. He wants a list of leftover TODO comments and their authors, and so far he has been searching files and checking git history one line at a time.

An agent built with the Claude Agent SDK can do both jobs in one query and return JSON. Marcus calls `query()` with the prompt "Find all TODO comments in this codebase and identify who added them" and supplies a JSON Schema through `output_format` in Python (`outputFormat` in TypeScript). The agent picks the tools itself: Grep to search for the TODO comments, and Bash to run git commands for blame information. It merges the findings into one structured response, which Marcus reads from `structured_output` on the result message. Git blame information might not be available for all files, so his schema leaves `author` and `date` optional.